**Decision guide: should you link your Claude billing in Warp?**

Warp is a Claude Marketplace partner product, filed under Agentic Infrastructure and marked "Powered by Claude." Its listing presents it as a way for engineering teams to build self-improving cloud software factories on open, flexible infrastructure. Warp supports linked billing, an arrangement in which Anthropic bills you for the Claude usage that happens inside Warp. The feature is in beta. Four questions help settle whether it suits you.

**1. Who bills your Claude Platform organization?** Linking carries a condition: Anthropic must bill your Claude Platform organization directly. If it does, you can link that organization in Warp, and from then on Anthropic bills you for your Claude usage there.

**2. How do you want to pay for that usage?** There are two routes. An organization with an existing Anthropic commitment can use it, and pay as you go is the other option.

**3. Are you planning to spend credits?** The listing warns that "Some credits can’t be used." Do not assume that every credit you hold will apply to Claude usage in Warp.

**4. Does Warp charge you a subscription?** Linked billing covers Claude usage. Any subscription that Warp charges is billed separately, so linking does not fold it into what Anthropic bills you for Claude usage.